**A subset of OAuth and OpenID Connect, chosen for simplicity**

Security, interoperability and simplicity are the reasons for adopting only part of ten existing standards. Two are IETF drafts: draft-ietf-oauth-v2-1-13 (OAuth 2.1) and draft-ietf-oauth-client-id-metadata-document-00 (Client ID Metadata Documents). Six are RFCs: 6750 (bearer token usage), 7591 (dynamic client registration, now deprecated here), 8414 (authorization server metadata), 8707 (resource indicators), 9207 (authorization server issuer identification) and 9728 (protected resource metadata). The last two come from OpenID Connect: Discovery 1.0 and Dynamic Client Registration 1.0. The mechanism built on this selection is Model Context Protocol (MCP) authorization, specification version 2026-07-28.